# What session events establish, and what they leave open

The reference custom tool loop for Claude Managed Agents in Python relies on the session's events (`beta.sessions.events` in the `anthropic` SDK) for the state of every tool call. Because that state comes from the session, the loop can reconnect after a dropped stream or resume in a new process. One cost remains: a tool that was running when the process died runs again.

Events are weaker evidence on the question of consent. A call whose `evaluated_permission` is `ask` waits for a `user.tool_confirmation`, and the loop accepts the first processed one from any sender. A script able to use an API key, a Claude API access token or a self-hosted worker's cloud credentials can be that sender and approve its own call.

The first remedy is to deny scripts access to those credentials. Where that is impossible, the client keeps its own record: it stores the user's answer before sending it, and runs an `ask` call only if the record allows it. In this sketch, `save_answer` and `approved_by_user` are functions that you write, and `send` is the loop's helper that retries failed sends:

```python
async def confirm(call) -> None:
    approved = await approved_by_user(call.name, call.input)
    save_answer(call.id, approved)  # record first
    await send(
        {
            "type": "user.tool_confirmation",
            "tool_use_id": call.id,
            "result": "allow" if approved else "deny",
        }
    )
```

Before executing an `ask` call, the client looks up the call's ID in that record. An allow that a script sent has no matching entry there, so the tool does not run.